At a biotech company on the Claude Team plan, the scientists have asked Farah, the Organization Owner, to get them set up for running single cell analyses through Claude. She is unsure how much of the job is hers. On Team and Enterprise plans, setup of the 10x Genomics integration has two halves. The Organization Owner makes the desktop extension available to the organization under Admin settings > Connectors on the "Desktop" tab. If the Allowlist that restricts extensions is on, Farah adds 10x Genomics with "Add to your team". If it is off, users can already reach the directory. Individual users still install the extension themselves inside the Claude Desktop App, through Settings > Extensions, and authenticate with a 10x Cloud Analysis account.